A solutions architect at a university help desk is planning a Zoom Contact Center project that needs sign-in, REST calls, and cobrowse for students who use the web chat. She asks which other references in the Zoom plugin will be involved.

The `build-zoom-contact-center-app` skill, part of the partner-built Zoom plugin in the anthropics/knowledge-work-plugins repository, names the sibling skills it chains with:

- Auth and in-client app identity: `zoom-apps-sdk` and `oauth`
- Contact Center REST workflows: `rest-api`
- Cobrowse on web voice and chat channels: `cobrowse-sdk`

Each is referenced by a relative path, such as `../oauth/SKILL.md` or `../cobrowse-sdk/SKILL.md`. Her sign-in work falls under the first line, her REST calls under `rest-api`, and the web chat cobrowse under `cobrowse-sdk`.